A superintendent in a rural district worries about nine o'clock at night. If a student writes something serious to a study chatbot then, no teacher is at a desk to see the alert.

Keanon O'Keefe, MagicSchool's Senior Product Manager for AI Trust, Safety, and Quality, described two approaches in a Q&A with Anthropic about the K-12 AI platform. One option is to pause MagicSchool's interactive student chat rooms, which prevents any student interaction after classes. For after-hours monitoring, he said, some schools and districts employ additional platforms or companies that offer human review of flagged messages. O'Keefe presented neither as mandatory. He explained that each district is governed by its own policies and protocols, so what happens after the initial alert and student response varies from one district to another.